**The partial JSON parser in the Anthropic SDK for TypeScript**

The directory `src/_vendor/partial-json-parser` in the Anthropic SDK for TypeScript, published on npm as `@anthropic-ai/sdk`, holds a partial JSON parser, which handles JSON text that has been cut off before its end. The code is vendored, meaning that a copy is kept inside the SDK's own repository. It comes from the npm package `partial-json-parser` (https://www.npmjs.com/package/partial-json-parser) and was updated to use TypeScript. The copy is not identical to the original, because `parser.ts` carries local changes.